Tenants ask a property manager's chatbot about pets and parking. The replies from `claude-sonnet-5-5` are accurate, but none of them shows which building rule backs it up. The developer considers switching references on for lease terms only and leaving them off for newsletter snippets sent in the same call.

The documents are passed as `search_result` blocks in the Claude Messages API, and citations on those blocks are disabled by default. They are turned on with the optional `citations` object:

```json
{
  "type": "search_result",
  "source": "kb://lease-pets",
  "title": "Lease: Pet Policy",
  "content": [{"type": "text", "text": "Up to two cats are allowed per unit."}],
  "citations": {"enabled": true}
}
```

The split plan won't work, though. All search results in a single request must use the same citations setting, so the lease blocks and the newsletter blocks in that request both get `"enabled": true`.